**Q: New Console Admin API key in hand. How do I read the status codes when I try it on Safety Cases?**

On Claude Platform, set `ANTHROPIC_ADMIN_KEY` to the key and list cases with the beta Safety Cases API. In the Python SDK:

```python
import os
import anthropic

client = anthropic.Anthropic(api_key=os.environ["ANTHROPIC_ADMIN_KEY"])

for case in client.beta.compliance.review.cases.list(limit=100):
    print(case.id)
```

A 200 means that the key can list Safety Cases, and an empty list still counts. A 401, 403, or 404 means that it can't. In that case, confirm that you sent the whole key, then create another Console Admin API key and retry. If the replacement key also returns 403 or 404, the API isn't available to your organization.